**Claude logo color on the Claude button**

The Claude logo on the sign-in and Linked billing buttons of Claude Platform OAuth (beta) is colored `#D97757`. Switching between the light button and the dark button changes the background, hover background, text and border colors, but the logo keeps this value in both. The button's CSS sets it directly, without a variable:

```css
.claude-button path {
  fill: #D97757;
  stroke: none;
}
```